**Briefing for the general counsel: the employment-legal plugin**

**Subject.** The Employment Counsel Plugin (`employment-legal`) in Anthropic's anthropics/claude-for-legal repository. Its outputs are drafts for attorney review.

**Who uses it.** The README names three roles. As GC, you are the escalation recipient for high-risk terminations and RIFs (reductions in force). Employment counsel handle termination review, policy drafting and wage/hour analysis. HR business partners handle hiring review, handbook questions and first-line wage/hour Q&A.

**Reviews of individual decisions.** `/employment-legal:termination-review` includes high-risk flag detection. Offer letters and restrictive covenants go through `/employment-legal:hiring-review`, which adds a jurisdiction check. For a proposed worker engagement, `/employment-legal:worker-classification` gives a classification and flags misclassification gaps.

**Investigations.** Five skills, each invoked with the `/employment-legal:` prefix, cover internal investigations. `investigation-open` starts a matter, and `investigation-add` takes in documents, interview notes or observations. `investigation-query` answers questions against the log. `investigation-memo` drafts or updates the privileged memo, and `investigation-summary` turns that memo into an audience-specific summary.

**Leave deadlines.** Staff record a new leave in the leave register with `/employment-legal:log-leave` and check open leaves for deadline alerts and required decisions with `/employment-legal:leave-tracker`. Those are interactive skills, which run only when invoked. A scheduled agent named leave-tracker also runs, by default weekly on Monday. It monitors open leaves with hard legal deadlines under FMLA, state equivalents such as CA CFRA and NY PFL, USERRA, and ADA leave as accommodation, and it raises decision-point alerts before a deadline is missed.

**Not for an in-house team.** `/employment-legal:matter-workspace` (new, list, switch, close, none) manages matter workspaces for multi-client private practice only.